**We have a Zero Data Retention arrangement on Claude Platform on AWS and want a higher tier. A friend at another company used a Console form. Can we?**

No. The form is closed to organizations with a Zero Data Retention (ZDR) arrangement, HIPAA readiness enabled, or customer-managed encryption keys (CMEK) turned on. Even with the required IAM actions, you'd see **Contact sales** or get an error on sending. Send the same details to your Anthropic account representative or Anthropic support, a route open to any organization.

Your friend's path: sign in to the Claude Console as Admin, open `platform.claude.com/spending/rate-limits`, click **Request higher limits**, complete every field, and click **Send request**. Anthropic support answers at the contact email, and each organization gets one request every 24 hours.